Noor is hand-coding an MCP server for a travel agency and wants it to deliver itinerary-writing instructions to Claude. With no helper library, she needs to know which requests to answer and what each reply holds.

Skills over MCP, built on the MCP Skills extension, covers this. A skill is a folder with a `SKILL.md` file, and her server answers three methods:

* `skills/list` returns one entry per skill in `skills`.
* `skills/get` returns the current entry for `params.uri` in `skill`. For a connector, each load needs this call.
* `resources/read` returns one `contents` item with the requested `uri` and `text` or `blob`.

All three results include `resultType: "complete"`, an integer `ttlMs`, and `cacheScope` set to `"public"` or `"private"`. These are the shared members, with an example integer:

```json
{ "resultType": "complete", "ttlMs": 60000, "cacheScope": "public" }
```